**Interview questions for a Claude Platform administrator, with model answers**

**1. A product team needs its own workspace, and an old workspace is being retired. What can be automated?**
Both tasks. Claude Platform has API operations that create, list and archive workspaces, and operations that manage the members of each workspace. A strong candidate says "archive" for the retired workspace and points to `https://platform.claude.com/docs/en/manage-claude/workspaces.md`.

**2. How would you report the rate limits for that new workspace?**
With the Rate Limits API. It has report endpoints for an organization and for a workspace, and those endpoints accept filters. The details are at `https://platform.claude.com/docs/en/manage-claude/rate-limits-api.md`.

**3. Where are service accounts managed?**
In the WIF Admin API, which manages three kinds of object: service accounts, federation issuers and federation rules. Its page is `https://platform.claude.com/docs/en/manage-claude/wif-admin-api.md`.

**4. Name the requests available for a telemetry destination.**
A telemetry destination is what gets added to set up OpenTelemetry API tracing on Claude Platform. Destinations and their workspaces are handled with five kinds of request: create, list, update, delete and test. Their reference is in the beta organization section of the API docs.

**5. Which response fields would you read after one of those destination requests?**
The response fields include `state` and `delivery_health`. A candidate who names both, and who remembers that a test request exists beside the other four, has worked with this part of the platform.